Benchmarks and thresholds turn the measurements from a Claude ticket-routing evaluation into a verdict. An evaluation script for a classifier on the Claude API can return whether each predicted intent was correct and how many tokens the call used, which yields accuracy and cost per classification. Those values do not define a good result, so clearly established thresholds are still required. With thresholds in place, a team can judge at scale and impartially which routing method is best and what needs to change to fit its requirements.